Measuring a prompt's token count can look like a read operation, yet Claude Models on Google Cloud (Anthropic managed) does not treat it as one. A tool that runs under the predefined IAM role `roles/claude.viewer` cannot count tokens, and its call to `POST /v1/messages/count_tokens` gets an HTTP 403 error from Google Cloud. Granting `roles/claude.user` or `roles/claude.admin` supplies what is missing, a permission named `messages.countTokens`.